Working through Anthropic's Research Desk workshop (in the GitHub repository anthropics/cwc-workshops), a backend engineer wonders what an analyst agent's output file must look like to count as finished. The answer is the "Scorecard delivered" criterion, first of five in the filing-analysis rubric, which grades each filing analyst that the desk dispatches for a stock ticker.

The criterion sets these conditions. The file `/mnt/session/outputs/scorecard.json` has to exist and parse as a single JSON object. Every required field must be present with its documented type: numbers appear as numbers, `guidance_tone` and `confidence` take one of their allowed values, and list fields stay within their caps. Finally, the analyst's final reply must contain the same JSON.

A revenue figure written as a text string therefore misses the criterion, and so does a valid file paired with a final reply that leaves the JSON out.